Moving from pilot to production with Claude was already under way at several organizations, according to Anthropic's Enterprise AI Transformation Guide for Retail. Anthropic made the claim while inviting retailers to begin their own AI transformation in partnership with the company. The three examples that it gave by name were Lotte Homeshopping, L'Oréal and Shopify.